A newsroom connected Claude to its internal archive search some months ago. Nobody has changed the connection's secrets since, and a private key sits in a shared folder where a developer saved it during setup.

Two practices for MCP tunnels on Claude Platform, which are in research preview, apply here. The first is rotation. The tunnel's server certificate and its tunnel token should be rotated on a regular schedule, and they should be rotated immediately whenever compromise is suspected, without waiting for the next planned date.

The second is protection at rest. Private keys and tunnel tokens should be handled under the organization's own secrets-management practices. The newsroom should bring the key and the token under whatever process guards its other secrets, then put certificate and token rotation on the calendar.